`api_key_scope_missing` is an error code from the Claude Tag API, which is in beta for Claude Enterprise organizations and manages the bundles attached to Slack channels. It means the API key doesn't have the scope that the request requires. `GET` requests require `read:claude_tag`, while `POST` and `DELETE` requests require `write:claude_tag`. The fix is to use a key with the matching scope. Only the organization's primary owner can create a key, in **Organization settings > API**. Limit who holds a write-scoped key, since it can change credentials and network access that people added in claude.ai.